Riders ask a bicycle-parts seller's chat about orders, and the Python developer wants the second call to carry just the rider's latest question, without the instructions and history repeated.

Message threads, a beta feature of the Claude API, allow this. Turn 1 creates a thread with the full conversation and the system prompt. Turn 2 continues it by naming the `id` of the turn-1 response:

```python
import anthropic

client = anthropic.Anthropic()

first = client.beta.messages.create(
    model="claude-opus-5-6",
    max_tokens=1024,
    cache_control={"type": "ephemeral"},
    system="You are a support agent for Acme. Keep replies short.",
    messages=[{"role": "user", "content": "Hi! I have a question about an order."}],
    thread={"type": "create"},
    betas=["message-threads-2026-08-12"],
)

second = client.beta.messages.create(
    model="claude-opus-5-6",
    max_tokens=1024,
    cache_control={"type": "ephemeral"},
    messages=[
        {"role": "user", "content": "How long does standard shipping usually take?"}
    ],
    thread={"type": "continue", "previous_message_id": first.id},
    betas=["message-threads-2026-08-12"],
)
```

The second call has no `system` or `tools`, because the thread keeps those from the create request. It repeats `model`, `cache_control` and `betas` unchanged. A third turn would continue from `second.id`.